**Requirements for MCP servers behind a Claude Enterprise tunnel**

MCP servers that are reached through a Claude Enterprise MCP tunnel have to satisfy three conditions. They must use the Streamable HTTP transport, they must require OAuth, and they must fit the limits for MCP servers. These conditions are prerequisites of the tunnel setup for Kubernetes, and they apply to the organization's own servers, which the tunnel stack routes to and which are added as connectors.